Claude Haiku is the low-token-intensity model that Claude Enterprise admins are advised to evaluate for high-volume, low-complexity workflows. Summarizing support tickets and generating first-draft emails are typical examples of such work. For these use cases, Haiku can significantly reduce consumption, meaning the tokens drawn from the organization's shared usage pool. The recommendation is to assess whether Haiku is the better fit for a given workflow, and it applies to work that is both frequent and simple.